**How to track who can configure Claude in Slack channels**

An org owner or admin can hand channel configuration to an individual member or to an RBAC (role-based access control) role. The Compliance API records both paths, using four activity types.

1. Request the four types together.

```
GET /v1/compliance/activities?activity_types[]=ccr_channel_manager_added&activity_types[]=ccr_channel_manager_removed&activity_types[]=ccr_role_channel_assignment_updated&activity_types[]=ccr_role_channel_assignment_deleted
```

Keep paging until `has_more` is `false`, because a page can hold fewer than `limit` activities while more remain.

2. Handle individual assignments. `ccr_channel_manager_added` means a member was assigned to manage the Claude-in-Slack configuration of one channel, and `ccr_channel_manager_removed` means that assignment was taken away. Both give the member's tagged ID in `user_id`, the channel in `slack_channel_id`, the workspace in `slack_team_id`, and the channel's Claude agent (cagt_...) in `agent_id`, which the assignment is recorded against.

3. Handle role updates. `ccr_role_channel_assignment_updated` appears when the list of channels a role's holders may configure through the delegated Claude-in-Slack channel-manage surface is set or replaced. `previous_channel_count` is the number before the write and `channel_count` the number after. Values of 4 and 6 mean the role went from four channels to six. Because the list can be replaced, equal counts do not prove that the channels are the same.

4. Handle role deletions. `ccr_role_channel_assignment_deleted` appears when the role's channel assignment row is removed. Set the count for that `role_id` to zero, since the role reverts to granting no channels. Its `previous_channel_count` is the number of (team, channel) pairs assigned before deletion.